**Standard API pricing and PDF documents**

Standard API pricing is what the Claude API applies to a PDF: the document is billed through its tokens, with no additional PDF fee on top. Two properties of the file determine how many tokens it comes to. One is the total amount of text extracted from the document, and the other is the number of pages, since every page is also converted into an image. The response's `usage` object reports token consumption, including `input_tokens`.